**Troubleshooting: the guessed `Of*` field name is wrong (Anthropic Go SDK)**

*Situation.* A developer adds bash to a Claude API request in Go. Web search was declared earlier as `OfWebSearchTool20260318` holding a `WebSearchTool20260318Param`, so the developer derives the bash field the same way, by putting `Of` in front of the struct name and dropping `Param`. The result is not the field that bash uses.

*Cause.* The `Tools` field takes a slice of `ToolUnionParam`, a union with an `Of*` field for each kind of tool. For some tools the field name echoes the struct name, and for others the words are reordered or dropped:

| Tool | Union field | Struct | Mirrors? |
|---|---|---|---|
| Web search | `OfWebSearchTool20260318` | `WebSearchTool20260318Param` | yes |
| Code execution | `OfCodeExecutionTool20260120` | `CodeExecutionTool20260120Param` | yes |
| Bash | `OfBashTool20250124` | `ToolBash20250124Param` | no |
| Text editor | `OfTextEditor20250728` | `ToolTextEditor20250728Param` | no |

*Fix.* Copy the pair exactly. A tool you define yourself, a `ToolParam`, goes in through `OfTool`:

```go
Tools: []anthropic.ToolUnionParam{
    {OfBashTool20250124: &anthropic.ToolBash20250124Param{}},
    {OfTextEditor20250728: &anthropic.ToolTextEditor20250728Param{}},
    {OfTool: &lookupTool}, // lookupTool is your own anthropic.ToolParam
},
```

*What needs no fixing.* The empty braces on bash and text editor are correct. Their `Name` and `Type` fields are `constant.*` types that marshal properly when left unset. Only the tool-search params require an explicit `Type`.

*What comes next.* A correct declaration does not make bash run. Bash and text editor are client-executed, so your Go program has to act on each `tool_use` block for them locally. Web search and code execution differ in this respect, because the server runs them.